`think hard`, `think harder` and `be thorough` are not keywords in Claude Code. They are ordinary prompt text that nudges Claude within its effort setting and does not raise that setting. Effort is the actual control for how hard Claude works on a problem. `ultrathink` is different and still works: including it asks for deeper reasoning on that single turn, while the effort setting stays as it was.